A podcast-notes startup uses Claude Sonnet 4.6 for summaries and Claude Haiku 4.5 for titles, both through the Claude API. It is adding Claude Models on Google Cloud (Anthropic managed), and a developer has begun sketching a lookup table to translate model names between the two platforms.

No format translation is needed for this pair. On the Anthropic managed offering, the model ID format matches the Claude API, both for the dateless IDs of the Claude 4.6 generation and later and for the dated IDs of earlier models:

```text
claude-sonnet-4-6
claude-haiku-4-5-20251001
```

The developer should confirm which Google Cloud offering is in use, because the other one differs. Claude Models on Google Cloud (Google managed) matches the Claude API for the 4.6 generation and later, but writes earlier models with `@` before the date, as in `claude-haiku-4-5@20251001`.